When one cohort of clinic students leaves, the next one receives a handoff memo for each case, which Claude for Law School Clinics generates through `/semester-handoff`. That command closes no cases itself; matters ending with the semester are given a last `/status internal` memo and shown as closed in the handoff document. For incoming students, the plugin offers practice exercises, a walkthrough of the tools and the clinic's procedures through `/ramp`, an onboarding command that leaves the professor's own orientation in place.